An Azure-hosted Microsoft Foundry deployment supports Claude's web fetch tool on all models through the Messages API, in a single version: `web_fetch_20250910`, the basic fetch. Three features of later versions are therefore missing there, namely dynamic filtering (Claude filtering fetched content with code), response inclusion and cache bypass. The tool entry for such a deployment looks like this:

```json
{
  "type": "web_fetch_20250910",
  "name": "web_fetch",
  "max_uses": 5
}
```